**`context_management` must be absent from a summary request**

`context_management` is the Claude Messages API field that configures threshold compaction and context editing. It can't appear on the same request as `compaction`, the parameter that starts on-demand compaction (beta, header `compact-2026-09-04`). When the application asks for a summary, the request includes the parameter below and leaves `context_management` out:

```json
{
  "compaction": {"type": "summarize"}
}
```